A pull request titled "speed stuff" lands in the repository of a customer-support triage bot built on the Claude API. It reorders the prompt for caching, lowers effort and adds tool timeouts, all in one diff. The reviewer can't tell which part did what, or which parts were ever tested.

Latency changes to a Claude API application come as one diff per change, so each effect can be told apart and each change reverted alone. Every diff carries one of three tags:

- **measured**: timed, and checked on the eval, the project's quality test set
- **proposed**: an edit that hasn't been measured yet
- **quality not checked**: timed at most

The author splits the work in three. The caching diff was timed and evaluated, so it is measured. The effort diff was only timed, so it is quality not checked. The untested timeout diff is proposed.